An S3 Inventory report in a customer-owned storage bucket for Enterprise Frontier Safeguards (beta) expires at 14 days, and a multipart upload that never finished is stopped at 7. Old object versions in the `slab/` and `media/` prefixes last 3 days before deletion, and leftover delete markers get cleared. This routine cleanup comes from the bucket's lifecycle rules, which the setup file from the Claude Console creates.